```text
fallbacks.{index}.thinking: `thinking.type` "between_tools" cannot be set on a fallback entry; set it on the top-level `thinking` instead
```

The Claude API sends this 400 `invalid_request_error` when an entry in `fallbacks` has its own `thinking` of type `between_tools`. It applies to server-side fallback, the beta that retries refused requests on another model. Move the type to the request's top-level `thinking`, or give the entry a different type.